**What's the end-to-end order of work for building and shipping a Claude plugin?**

There are seven steps, taken in this order:

1. Lay out the plugin by creating its folder and manifest and referencing any MCP server it uses.
2. Write the skills as `SKILL.md` files.
3. Build the MCP server, if the plugin must reach your product or data.
4. Optionally add interactive UI with MCP Apps.
5. Test the plugin in Claude.
6. Publish by submitting the plugin to Anthropic's directory, submitting its MCP server as a connector, and maintaining the listing.
7. Measure whether people use it.

During the first step, check feature support across platforms, since chat, Cowork, and Claude Code load different parts of a plugin.